An engineering manager at a small logistics startup has one free hour and three complaints from her team: the API bill keeps rising, their agent's working context keeps filling up, and some answers are not smart enough. She wants a single talk that covers all three.

The Code with Claude session "Getting more out of the Claude Platform" was billed around those goals: "Cut cost, manage context, boost intelligence." Its description promised to show attendees how to put Anthropic's latest platform capabilities to work, and it used live demos to do so. The capabilities named were prompt caching, tool search, programmatic tool calling, compaction and the advisor strategy.

She can watch it through the "Watch recording" link on the session's page, at claude.com/code-with-claude/session/ldn-getting-more-out-of-the-claude-platform.